**Side by side: Developer and Admin in the Claude Console on Claude Platform on AWS**

A principal reaches the Claude Console by signing in from the Claude Platform on AWS service page in the AWS Console, through the federation flow. The IAM action `aws-external-anthropic:AssumeConsole` authorizes this sign-in. It binds to no workspace ARN, so its statement uses `Resource: "*"`. The session then has one of two Claude Console roles, Admin or Developer.

Some Claude Console pages bypass IAM action checks, which means the principal's IAM policies are not the limit there. The comparison below covers those pages and one button that IAM does check.

| Capability | Developer | Admin |
| --- | --- | --- |
| See usage, cost, and rate limits for the whole organization | Yes | Yes |
| See request metadata on the **Logs** page | No | Yes |
| Use **Request higher limits** on the **Rate limits** page | No | Yes, with two IAM actions |

An Admin session can also change settings that sit outside IAM. Spend limits are an example, both for the organization and for each workspace.

The two actions in the last row are `ListAccountRateLimitIncreaseRequests`, which makes the button visible, and `CreateAccountRateLimitIncreaseRequest`, which allows the request to be sent. Each is account-scoped: a statement whose resource is a workspace ARN does not grant it, so use `Resource: "*"`. Looking at the limits on that page needs neither action.

Choosing Developer does not confine a person to one workspace. Every session covers the organization, so `AssumeConsole` belongs only with principals who may see and act on all of it.